**If the last of ten seeded messages is malformed, does Claude Managed Agents start working on the first nine?**

It doesn't. Validation of `initial_events`, the events passed when a session is created, is all-or-nothing. When any single event fails, the whole create request is rejected and no session is created, so the nine valid messages aren't acted on either. Correct the bad entry and send the complete request again. As for what counts as malformed, the per-event content rules are the same ones the send-events endpoint applies, so content that endpoint would refuse is refused here too. Creation also limits the event types to `user.message` and `user.define_outcome`.